A maintainer named Tomás is writing a helper for the Anthropic SDK for TypeScript that depends on an API still in beta. His draft documentation tells users to switch on the beta themselves before they call the helper, and he wonders whether that step belongs to the user.

It does not. The `anthropic-beta` header is a comma-joined list, and the rules the Claude SDKs share, recorded in the CLAUDE.md file of `anthropic-sdk-typescript`, say how it gets filled. A method for a beta API adds that API's `anthropic-beta` value by default, joined with whatever betas the caller passed. A helper that needs a beta adds it the same way and doesn't ask the caller to add it.

Tomás deletes the manual step from his documentation. His helper adds the value it needs and keeps the caller's own betas in the list alongside it.